A meeting-scheduling agent begins each run with a small script that sends a stored client secret to the calendar provider and receives an access token in return. The developer notices that the token is fully readable inside the sandbox.

Vaults in Claude Managed Agents (beta) protect the secrets stored in them: for an environment variable credential, sandbox code sees a placeholder, and the real value is inserted only into outgoing HTTPS requests to allowed hosts. That protection does not extend to what a service sends back. When sandbox code uses a stored secret to fetch a token, the token arrives unredacted.

The exchange should move out of the sandbox. The developer's application fetches the third-party calendar token itself, stores it in the vault, and passes the vault's ID in `vault_ids` when creating the session.